To compare a vendor or customer agreement with an organization's configured negotiation playbook, the Legal plugin for Claude goes through the contract one clause at a time. It applies GREEN/YELLOW/RED flags and suggests specific redlines. The command for this is `/review-contract`, and the skill named `review-contract` flags deviations, generates redlines and supplies business impact analysis. As with every output of the plugin, the listing calls for review by licensed attorneys.